Claude Security billing is based on direct token cost, and no additional platform fee is added to scans. The feature is in beta for Claude Enterprise accounts, and an Enterprise plan that has Standard and Premium seats must turn on usage credits first. Costs scale with how large the repositories are and how often they change, so spend limits should be set in line with expected usage. Once Claude Security is enabled, a separate spend limit can be set for the feature itself.